A lawyer supporting an engineering group keeps a list of the company's AI tools. One tool was entered as something the company merely uses, though the company in fact supplies it, and he wants to correct the record.

That record is the AI system inventory in the practice profile of the `ai-governance-legal` plugin, published in Anthropic's anthropics/claude-for-legal repository. For each system, it stores a role (provider, deployer, etc.) and a tier under the EU AI Act. The inventory appears among the groups that `/ai-governance-legal:customize` lists, and that skill points to a dedicated editor for it:

```
/ai-governance-legal:ai-inventory
```

Running this command takes him to the editor built for the inventory, where the system's role is the entry to update.